**Is there a Claude plugin for pricing derivatives? I remember seeing one with "pyvar" in the name, but I don't know what it covers.**

That would be Pyvar Derivatives, a plugin listed in the Claude marketplace on claude.com. Its listing advertises 62 functions. On the modelling side, it names Black-Scholes (abbreviated BS), Heston, SABR, Dupire and LSM. On the instrument side, it names exotic options, bonds, IRS/CDS (interest rate swaps and credit default swaps) and FX (foreign exchange). The listing's own one-line summary reads: "62 functions: BS/Heston/SABR/Dupire/LSM, exotic options, bonds, IRS/CDS, FX". The marketplace page for Pyvar Derivatives also carries an "Add to Claude" link.